**Worked example: steering a live Claude Managed Agents run**

Suppose a Claude Managed Agents session, `$SESSION_ID`, is running and its owner wants to intervene. Every JSON payload here is sent to `POST /v1/sessions/$SESSION_ID/events`, using the event shapes in the reference that ships with Anthropic's launch-your-agent skill.

The gentlest move is a message. It may be sent while the agent works, and the agent picks it up at its next turn boundary:

```json
{"events":[{"type":"user.message","content":[{"type":"text","text":"..."}]}]}
```

If the agent has to be interrupted and redirected, the interrupt and the new message travel together, in that order:

```json
{"events":[{"type":"user.interrupt"},{"type":"user.message","content":[{"type":"text","text":"..."}]}]}
```

Later a `session.status_idle` event arrives with `stop_reason.type == "requires_action"` because a tool call awaits approval. The reply names the event in `tool_use_id` and sets `result` to `allow` or `deny`:

```json
{"events":[{"type":"user.tool_confirmation","tool_use_id":"<event id>","result":"deny","deny_message":"..."}]}
```

Custom tools are executed by the client, which returns their output this way:

```json
{"events":[{"type":"user.custom_tool_result","custom_tool_use_id":"<id>","content":[{"type":"text","text":"..."}]}]}
```

An owner who prefers working by hand can run `ant beta:sessions connect $SESSION_ID`, available in ant 1.32.0 or later. It follows the run live and accepts both messages and answers to tool confirmations, while adding `--web` brings up the Console session viewer locally instead. The command requires an interactive terminal, so scripts rely on the stream or on polling. That terminal must either have the same API key exported or be signed in to the key's workspace through `ant auth login`.